Engineers in a transportation department's directory group work in both the Roads and the Bridges organizations. The Bridges owner wants a setting changed for her engineers only, and the tenant administrator wants another changed for all of them.

Claude for Government Config has a group level for each need. Tenant-wide group settings sit between the tenant and the organization in the chain through which settings are resolved, and tenant administrators manage them. That level suits the change for all engineers.

Organization group settings apply only to people who are members of both the group and the organization, and organization owners manage them for their own organization. The Bridges owner uses these, and Roads engineers are unaffected. Each of them chooses the group in the scope bar on their own Config page.